**Five mistaken assumptions about workflow runs**

Developers who know ordinary delegation in Claude Managed Agents (beta, `managed-agents-2026-04-01`) often carry its habits over to dynamic workflows, where the agent starts a run and the server creates threads for it. These five assumptions don't hold.

*"The run will message the agent, and I'll see it."* Once `workflow_run.status_ended` has been sent, the server delivers an ending notice and the agent spends a turn on it. No stream carries the notice as an event, so waiting for `agent.thread_message_received` from the run is a dead end.

*"A `session.error` means the run is over."* When the model, an MCP server or credentials fail, `session.error` appears on the stream of the thread that hit the problem. The run survives unless one of its threads fails because of it and the workflow allows that failure to end the run, in which case the result is `program_error`.

*"A terminated thread delivered its result."* `session.thread_status_terminated`, seen on the primary stream, marks the thread as done and nothing more. The result a thread returns to the workflow is recorded by no event. An `idle` status is weaker still, because such a thread can pick up again.

*"A phase that ended succeeded, and its name identifies it."* Phase events indicate which declared stage is open. Whether the stage's work finished is not in them; the run's end event tells how the run ended. Names can repeat, so use each phase's `id`.

*"Run threads use up my 25 child threads."* The session's 25-child-thread limit excludes threads created for a workflow run. A run has a thread limit of its own, and exceeding it ends the run with `thread_limit_error`.